A game developer runs three Claude Code sessions at once under her claude.ai account while she edits levels in another window. The pop-ups on her desktop now name a session and quote the opening words of an answer. She finds herself reading each one and losing her place in the level editor.

These previews arrived in Claude Code 2.1.353 (December 18, 2026). On most claude.ai accounts, that release changed desktop notifications to include the session's name and the start of Claude's reply. Not every account was covered, so a teammate might see no previews.

To hide them, she opens the configuration:

```text
/config
```

There she turns off "Show previews in local notifications". If she later wants to tell her three sessions apart at a glance, that option is the one to revisit.